**I write my own JSON Schema and return tool definitions from `onlisttools` in my MCP App view. What do I do when that list changes mid-session?**

Call `app.sendToolListChanged()` whenever the list returned by your handler becomes different. That is how a view built on the `onlisttools` and `oncalltool` handlers updates its app tools, the tools Claude can call in the view, while a user has it open:

```ts
app.sendToolListChanged();
```

Check your SDK version first, since `app.sendToolListChanged` needs `@modelcontextprotocol/ext-apps` 1.7.0 or later. In the handler approach, the `App` constructor also takes `{ tools: { listChanged: true } }` as its second argument. Views that use `app.registerTool` work differently: they change tools through the handle that function returns.